Menu prices at a chain of cafés live in an old point-of-sale program, and a developer has Claude update them by operating the screen. Trying to cache the tool setup, she adds the caching marker to the settings of one individual member of the toolset, and it isn't accepted.

In the Claude API, the members of the computer use toolset load together as one definition, and the same is true of the browser use toolset. For that reason `cache_control` is not accepted inside a member's `configs` entry.

She should move `"cache_control": {"type": "ephemeral"}` up to the toolset entry in the `tools` array. The cache breakpoint then lands after the toolset's definition, and prompt caching covers the tool definitions from the first tool through that point. An `mcp_toolset` is handled the same way, with the marker on the entry.